**Q: The schema shows `speed: "fast"` for the model on dreams. Can I use that to get my memory store reorganized quicker?**

You can't. The schema for `POST /v1/dreams` (Claude API beta, header `anthropic-beta: dreaming-2026-04-21`) lists `"fast"`, but dreams, the jobs that reorganize a memory store from past sessions, accept only `"standard"`, which is also the default. The `model` parameter takes either a model ID string or an object with an `id` of 1 to 256 characters and an optional `speed`. With a placeholder for a model that Dreams supports:

```json
"model": {"id": "YOUR_MODEL_ID", "speed": "standard"}
```

That one model does all of the dream's work. When parsing the response, expect `model` to be an object every time, even if you sent only a string.